A company with multiple plants does not have to repeat the whole Claude for Manufacturing setup interview for each one. The `onboarding` skill directs Claude to take the plant names, establish a default site for runs that name none, and go through groups 4, 5 and 7 site by site while offering inheritance, for example: "Brantford — same vocabulary and capability as Fairview, or different? I only need the differences." This is group 6, Sites, in Anthropic's plugin.